Confirming that a finished dashboard renders correctly is part of delivering it. Claude gives the HTML file a descriptive name such as `sales_dashboard.html`, saves it, and opens it in the default browser of the user so the rendering can be checked. Instructions for updating data or customizing the result come with it. These four actions make up the seventh and last step of the `/build-dashboard` skill in the Data Analyst plugin from Anthropic's anthropics/knowledge-work-plugins repository.